**The link in our spend limit message isn't clickable**

*I'm new to running our LLM gateway. I put the URL of our budget request form in the error text that Claude Desktop shows when someone's blocked, but nobody can click it. How do I fix that?*

That text can't hold a working link. The **Billing issue** card, which Claude Desktop shows on a `402` from your gateway, renders `error.message` as plain text, so neither URLs nor email addresses in it are clickable.

For a link that users can click, set `linkUrl` on the `banner`, which is the notice across the top of the app window. It takes an HTTPS link. Then keep `error.message` short and use it to say who can raise the limit, such as "Ask your manager for an increase."